A high school computing teacher set up her small pocket computer over the weekend, and it now boots with three apps on it. She wants to keep changing those apps with her class and wonders which tool fits work on a device that is already set up.

The cardputer-buddy skill covers this stage. It is part of the cwc-makers plugin in Anthropic's claude-plugins-official GitHub repository, and it is for iterating on the MicroPython app bundle of the M5Stack Cardputer-Adv: Claude Buddy, Snake and Hello. It assumes the device has already been provisioned with the m5-onboard skill, which detects, flashes and installs. Her device meets that condition. The plugin installs with:

```
/plugin install cwc-makers@claude-plugins-official
```

She can invoke the skill as `/cardputer-buddy`, and Claude also triggers the plugin's skills automatically when they are relevant.